Before writing a line of her knitting-pattern explainer, a hobbyist developer has to choose how her laptop will prove its identity to the Claude API. She would rather not look after a long-lived secret.

The `ant` CLI, Anthropic's command-line tool for the Claude API, gives her two routes on her own machine. The first is a static API key exported as `ANTHROPIC_API_KEY`. The second is an OAuth profile: `ant auth login` opens a browser, trades the sign-in for a short-lived token, and saves the result as a profile on disk. With the profile there is no static key to manage, which matches what she wants.

```sh
ant auth login
ant auth status
```

An exported `ANTHROPIC_API_KEY` outranks the active profile, so she leaves it unset. `ant auth status` then tells her which credential source won.